Every few months, an engineer at a regional brewery issues a new server certificate by hand for the connection that lets Claude reach the brewery's batch-scheduling server. She missed the date once, requests failed, and she now wants the setup component to issue that certificate. She goes looking for a setting to flip on the running deployment.

For an MCP tunnel in Claude Enterprise, the way to do this is a replacement. To change the certificate option, she brings up a second install that uses the new option and then retires the install that is running now. The work has two parts: adding the second install, and removing the first one after the second passes the setup page's tool call test.

One precondition applies. If a replacement of the certificate authority (CA) is under way on the tunnel, she finishes that CA replacement before she starts.